In-house counsel at a furniture retailer has finished reviewing Claude's analysis of an incoming copyright demand. The finance team is notifying the insurer and asks her to attach the analysis to the notice.

When the user's role is lawyer or legal professional, the cease-desist skill in Anthropic's claude-for-legal ip-legal plugin places a "Privilege inheritance" block at the top of its triage memo. The block says the memo records the first-pass merit read and response posture on an adverse assertion and is attorney-client and/or work-product material. Its handling rule answers the finance request directly: "Do not forward, attach to an insurance tender without scrubbing, or share with counterparty." The block also directs that the memo be stored with privileged matter material and marked per house privilege conventions. She would need to scrub the memo before any insurance tender.